**What goes at the top of a Ruby script to load Anthropic's SDK?**

Two `require` lines. The getting-started example for the Anthropic SDK for Ruby requires `bundler/setup` first and `anthropic` second, and only then builds a client for the Claude API:

```ruby
require "bundler/setup"
require "anthropic"

anthropic = Anthropic::Client.new(
  api_key: ENV["ANTHROPIC_API_KEY"]
)
```

The string in the second line matches the gem's name, `anthropic`. That gem is installed by listing it in the application's Gemfile, for instance as `gem "anthropic", "~> 2.25.0"`, and it needs Ruby 3.2.0 or later.